**The `"user_profile"` value of `bill_to` and your logging duty (Claude API, Linked billing beta)**

`"user_profile"` is the `bill_to` value that bills a Claude API request to a linked customer's Claude organization under Linked billing, a beta feature of Claude Platform. A successful call returns an ordinary response with no sign of the payer, so write each such request to your own logs when you send it. Any request carrying `billing_policy` needs the `user-profiles-billing-2026-10-01` beta header. In the Python SDK:

```python
message = client.beta.messages.create(
    model="claude-opus-5-6",
    max_tokens=1024,
    messages=[{"role": "user", "content": "Hello, Claude"}],
    betas=["user-profiles-billing-2026-10-01"],
    user_profile_id="uprof_01HV9Z",
    billing_policy={"type": "billing_policy", "bill_to": "user_profile"},
)
# Record this request in your own logs as billed to the customer.
```